# What `third-party` and `custom_skill` mean in Claude Code telemetry

Seeing `third-party` as both plugin name and marketplace name means Claude Code applied its default redaction to a plugin that isn't built in and isn't from an official-tier marketplace; that placeholder shows up on the `plugin_loaded` event. A `skill.name` of `custom_skill` comes from the same default and appears on `skill_activated`. Where `plugin.name` and `marketplace.name` are simply absent for such a plugin, the event is `plugin_installed` or `skill_activated`, both of which omit them unless `OTEL_LOG_TOOL_DETAILS` is `1`.